The Figma ad-variation plugin that Anthropic growth marketer Austin Lau made with Claude Code took about 45 minutes to an hour to build. It replaced the copying, pasting and switching between Figma and Google Docs that creating ad variations had required. Anthropic's January 2026 article reported that the plugin saved him nearly 30 minutes every time he updated a large batch of creatives across multiple aspect ratios.